`managed-agents-secure` is a subcommand of the `claude-api` skill bundled with Claude Code. It compares the settings of an agent in Claude Managed Agents (beta), Anthropic's hosted surface for stateful agents, with the guide "Secure your Managed Agents deployment".

```text
/claude-api managed-agents-secure
```

Put the agent's ID after the subcommand to identify which agent to check. If you leave the ID out, the skill asks you for it.